A paralegal has four contracts stuck on his desk. Each feels like it needs someone else's decision, but he suspects they don't all belong with the same person.

The escalation-flagger skill in Anthropic's commercial-legal plugin (repository anthropics/claude-for-legal) starts its workflow by having Claude characterize the issue as one of four types. A dollar threshold issue means the contract value exceeds someone's approval authority. A term deviation means a term falls outside the playbook fallbacks, the alternative positions the team has documented as acceptable, so someone more senior must decide whether to accept it. An automatic trigger means one of the always-escalate items is present. A business decision is not a legal call at all, so it needs the business owner rather than legal leadership. He can describe each contract's issue after `/commercial-legal:escalation-flagger` to have it sorted and routed.